**Knowing that a plugin check succeeded**

Aiko wrote a pre-commit script that searches her plugin checker's output for the word "warning" and guesses from that whether the commit may proceed. The guess keeps going wrong.

Claude Code's `claude plugin validate` already gives scripts a usable signal. It prints the file it validated, any errors and warnings with their paths, and a verdict line, and the exit code follows that verdict.

Exit `0` goes with one of two lines: `Validation passed` or `Validation passed with warnings`. Either way, the manifest loads. A run with warnings therefore still exits `0` by default. If the run used `--strict`, which treats warnings as errors, exit `0` also means there were no warnings.

Aiko replaces her text search with the exit status:

```bash
claude plugin validate ./my-plugin --strict && echo "ready to commit"
```